**For streaming Managed Agents session events on Claude Platform on AWS, I just reuse `Authorization: Bearer` with my Anthropic API key, right?**

That isn't how Anthropic's curl example for AWS authenticates. It signs the request with AWS SigV4 using AWS credentials in place of a bearer API key:

```bash
curl https://aws-external-anthropic.$AWS_REGION.api.aws/v1/sessions/$SESSION_ID/events/stream \
    -H 'anthropic-version: 2026-10-21' \
    -H 'anthropic-beta: managed-agents-2026-04-01' \
    --aws-sigv4 "aws:amz:$AWS_REGION:aws-external-anthropic" \
    --user "$AWS_ACCESS_KEY_ID:$AWS_SECRET_ACCESS_KEY" \
    -H "x-amz-security-token: $AWS_SESSION_TOKEN" \
    -H "anthropic-workspace-id: $ANTHROPIC_AWS_WORKSPACE_ID"
```

Three pieces handle authentication for this beta Stream Events call. The `--aws-sigv4` option takes `aws:amz:$AWS_REGION:aws-external-anthropic`. The `--user` option supplies the access key id and secret access key, joined by a colon. The `x-amz-security-token` header carries the session token from `AWS_SESSION_TOKEN`.